**Q: Haiku is the smallest model, so Haiku 5.5 should get the first token out soonest, right?**

The phone line results in the Claude Cookbook latency optimization eval (November 2, 2026) showed otherwise. Time to first token (TTFT), the wait before any response appears, came down to whether the first call thinks. Choosing Haiku 5.5 made that call think and pushed TTFT back. So did prefetching the claim, which means doing the agent's first lookup in advance. Model size and effort barely mattered among the Opus 5.5, Sonnet 5.5 and Haiku 5.5 settings tested, and returning bigger pages for long results didn't seem to affect TTFT much. These findings came from a synthetic workload on the Messages API.